**Q: When is it safe to restore hosts that were taken down earlier in a Claude Enterprise MCP tunnel certificate option change, and which install do they attach to?**

Add them back only if the second install, which uses the new certificate option, has passed the setup page's tool call test. In the sequence, this step follows moving any remaining added hosts and removing the first install. It covers hosts removed for either of two reasons: to stay within three tunnel clients (pods and hosts), or to remove the first install early. When you add each host, use the second install as its first host, not the install that you replaced.